**Took our grant-related hosts out of the allowed hostnames for a rollback, and now self-hosted Claude Managed Agents won't boot because a different setting still names them. Add them back?**

No, remove them from that other setting as well, along with any entry that ends up empty. In a rollback of a deployment that uses workload authorization grants (beta), two kinds of host stay out of the old release's `mcp` lists and `CMA_MCP__ALLOWED_HOSTNAMES`: the host of each `wag` credential, and the host of each authorization server. When a server can't start because another setting lists those hosts, the fix is to extend the removal there. They return only on a release with grants, as the last step.